**Delegation and workflows keep separate rosters**

Being allowed as a delegation target does not make an agent available to a workflow, the background program that runs many agents in Claude Managed Agents (beta). The reverse holds as well. Each use has its own list in a `multiagent` block of type `multiagent_20261001` (not offered on Amazon Bedrock). The lists begin empty and share their entry rules. Direct delegation reads `subagents.predefined_agents`, and workflows read `workflows.predefined_agents`.